**The `Cross-matter context:` flag, set to `off`**

`Cross-matter context:` is a flag in the practice-level CLAUDE.md, the practice profile of Anthropic's claude-for-legal product-legal plugin. Its default is `off`. According to the plugin's matter-workspace skill, while it is off a skill working in matter A "never reads" files in `matters/B/` for any other matter B, where a matter is one client engagement with its own folder. The skill describes this as "the confidentiality guarantee the setting exists to provide."